A cloud administrator at a publishing company is scripting the setup of Cloud Storage buckets for one Claude API user profile. She plans a bucket now and more later, and asks whether each needs its own tag value and whether that value will rotate.

The answer is in the profile's Google-managed data controls, the object that holds its key and bucket settings for Claude on Google Cloud's Agent Platform. Its `bucket_label_value` string is the label value that every bucket set up for that profile must have. One value serves all of the profile's buckets, and it never changes, so she can read it once and reuse it.

She gets it from the `BetaGoogleManagedDataControls` object returned by this beta endpoint:

```http
GET /v1/user_profiles/{user_profile_id}/providers/google/data_controls
anthropic-beta: google-managed-data-controls-2026-09-01
```